A used-car marketplace has an agent write listing text for several hundred vehicles, and the developer's event loop is a long chain of string checks that keeps missing cases. The agent runs on Claude Managed Agents (beta) with dynamic workflows, where work with many pieces is handled as a workflow run. All of a run's events begin with `workflow_run.`, so one prefix check can route them to four handlers:

| Group | Events |
|---|---|
| Creation | `workflow_run.created` |
| Status | `workflow_run.status_running`, `workflow_run.status_idle`, `workflow_run.status_ended` |
| Errors | `workflow_run.error` |
| Phases | `workflow_run.phase_started`, `workflow_run.phase_ended` |

These events arrive on the stream of the session's primary thread, and listing the session's events returns them as well. They have no webhooks. The client doesn't see the workflow itself or the agent's calls that start and manage runs, so these seven events are how it follows a run.